A real estate portal sends the full text of many lengthy listing brochures to Claude in one bulk submission. The job holds only 20,000 requests, yet the call comes back with HTTP status 413 and the error `request_too_large`.

Size in bytes is the thing to check. A request to the Message Batches API, which handles Messages requests asynchronously, cannot total more than 256 MB, and going over can produce exactly this 413 error. A batch is capped at 100,000 Message requests or 256 MB, whichever comes first, so long prompts can hit the size limit while the count is still low.

The developer should measure the total request size before sending and divide the brochures among several batches, each within 256 MB.